**Beta `mid-conversation-system-clear-at-2026-08-21`**

This Claude API beta enables turn-scoped system messages, which are reminders that apply to one turn only. The message is appended after the `tool_result` message it concerns:

```json
{"role": "system", "clear_at": "next_user_message", "content": "Only two search calls remain."}
```

It is the form to use on models with preserved thinking (Claude Fable 5.2 and 5.1, Claude Mythos 5.2 and 5.1, Opus 5.5+, Sonnet 5.5+, Claude Haiku 5.5), where each thinking block is checked against the conversation that came before it. Sonnet 5.5 has an exception: do not send it a reminder after every tool result, in this form or any other.